**The `compliance_review_notice` object**

`compliance_review_notice` is the fixed `type` value of each notice returned by `GET /v1/compliance/review/notices` in the Claude API's beta Compliance API. A notice has these other fields:

- `id`: the unique ID of the notice (`rvn_...`)
- `case_ids`: the cases the notice is about
- `created_at`: when Anthropic sent it
- `kind`: what kind of notice it is
- `message`: the text of the notice
- `organization_id`: the UUID of the organization it is for
- `respond_by`: the time by which Anthropic asks for an answer, or null